After registering a new place for her organization's Anthropic traces to go, a backend developer named Ingrid wants to confirm that anything has been delivered there yet.

She can read `delivery_health.traces` from the `anthropic_telemetry_destination` data source in Anthropic's Terraform provider. It gives the most recent results of span deliveries to the OpenTelemetry destination in three read-only strings:

- `last_error` describes the most recent failed delivery and is `null` if no delivery has failed yet.
- `last_error_at` is the time of that failure and is null until a delivery first fails.
- `last_success_at` is the time of the most recent successful delivery and is `null` if no delivery has succeeded yet.

```hcl
output "last_success" {
  value = data.anthropic_telemetry_destination.main.delivery_health.traces.last_success_at
}
```

A time in that output tells Ingrid that at least one delivery has succeeded.